# Design note: which setting wins in MCP Inspector

Several MCP Inspector settings can arrive from more than one place, and who reads each variable differs among the web client, CLI, TUI and `mcpdo`, the experimental connection client installed as a separate bin.

**A flag beats its environment variable.** In the web client, `--webhook-public-address <url>` overrides `MCP_WEBHOOK_PUBLIC_ADDRESS`. It names the public base URL, typically a tunnel you operate, where MCP servers reach the Events webhook receiver, and `/webhooks/events` is added unless the value already ends that way. In the CLI and TUI, `MCP_CLIENT_CONFIG_PATH` is the fallback for `--client-config`, and `MCP_OAUTH_CALLBACK_URL` is the fallback for `--callback-url`. `mcpdo` reads both variables.

**A flag beats the client config file.** The install-level config defaults to `~/.mcp-inspector/storage/client.json`. Three CLI and TUI flags override it: `--client-id` for a static client, `--client-secret` for a confidential client, and `--client-metadata-url` for a CIMD metadata URL. They have no environment equivalents.

**A file path beats a directory.** `MCP_STORAGE_DIR` moves both `<dir>/oauth.json` and `<dir>/secrets.json` for all four programs. `MCP_INSPECTOR_OAUTH_STATE_PATH` replaces only the OAuth state path and takes precedence, though just the CLI, TUI and `mcpdo` read it.

**One limit cannot be overridden.** The OAuth redirect URI, `http://127.0.0.1:6276/oauth/callback` by default, must use `localhost`, a `127.x.x.x` address or `[::1]`. The authorization code reaches the local listener over plaintext `http`, so other hosts are rejected.

**A variable can match a flag.** For `mcpdo`, a non-empty `NO_COLOR` does what `--plain` does and strips ANSI styling from all `--format text` output. The CLI reads it too and drops styling from the sign-in prompt on stderr.